Claude Security scans codebases for vulnerabilities and drafts targeted patches for the problems it finds. As Anthropic describes the product, each finding arrives together with a proposed fix, which the team then reviews. The patches are drafts put forward for that review. Anthropic released Claude Security in public beta for Claude Enterprise customers on April 30, 2026.